Contact Name, Contact Address and Contact Tag are the headers of the CSV or XLSX file used to bring labeled contacts into TRES through the TRES Finance plugin for Claude Code. Parsing, row validation and an import preview come first, followed by batched calls to `setCustomAccountName` / `setCustomAccountNameLabelTags` with progress and failure reporting. The skill that performs this import is named `tres-import-contacts`.